**Did the message format on the wire change with the `MessageParam` split?**

We have a proxy that logs and replays Claude API requests. The new Anthropic SDK versions for API version `2026-10-21` reworked `MessageParam`, so do I need to update the proxy's parser for a new message shape?

**Answer:** Not on account of this change. The requests that the SDK sends have the same fields and values as before; the split happened in the SDK's types. `MessageParam` used to be one type for all roles. It's now a union with one type per role: `UserMessageParam`, `AssistantMessageParam`, and `SystemMessageParam`. The beta type follows the same pattern, with `BetaMessageParam` as a union of `BetaUserMessageParam`, `BetaAssistantMessageParam`, and `BetaSystemMessageParam`. The code to review is application code that uses those type names.